When a custom tool call is refused by its permission policy in Claude Managed Agents, which is in beta, the agent gets a tool result stating that the call was denied. Your application, which normally executes custom tools, must leave that call unexecuted. To recognize this case, read the call's `evaluated_permission` field before running anything: a refused call has the value `deny`.